**Keeping a re-run from duplicating a dashboard row**

A live dashboard in Claude for Manufacturing is rebuilt by a later run out of rows left by earlier runs. Repeating a run must not add a second row, so each write carries a key and the repeat replaces the row it wrote before. This keyed-write rule is the one requirement added on top of the ordinary contract rules, and it applies to the contracts that are stored records rather than handoffs from one skill to another.